**Decision guide: choosing a tool in the Drata plugin for Claude**

The Claude marketplace listing for Drata says that Drata's MCP (Model Context Protocol) server allows automating all aspects of GRC, meaning governance, risk and compliance, directly inside the Drata platform. It describes full-lifecycle coverage of controls, policies, risks, evidence, frameworks, vendors, personnel, and devices. The questions below match common tasks to the tool names on the listing.

**Is a new record being added?** Four record types have a create tool. A control uses Drata_createControl, evidence uses Drata_createEvidence, a risk uses Drata_createRisk and a vendor uses Drata_createVendor.

**Does the task concern vendors?** Six tools apply. Drata_listVendors lists them and Drata_getVendor gets one. Drata_listVendorDocuments and Drata_listVendorSecurityReviews list vendor documents and vendor security reviews. Drata_createVendor adds a vendor, and Drata_deleteVendor removes one.

**Is the task about people?** Drata_listPersonnel lists personnel, and Drata_listPersonnelGroups lists personnel groups.

**Is it about equipment?** Drata_listDevices is the tool named for devices.

**Is it about policies or requirements?** These have separate list tools, Drata_listPolicies and Drata_listRequirements.

**Is it about risk registers or workspaces?** Drata_listRiskRegisters covers the first and Drata_listWorkspaces the second.

The last four questions draw on the seven list tools that sit outside the evidence and vendor groups. For devices, personnel and policies, the only tools on the listing that carry those names are list tools, and none of the three has a create tool.